# Fact Sheet: What Changes and What Does Not Between Foundry Hosting Variants

Threshold compaction (beta, Messages API) has the API summarize older context when a conversation reaches a token threshold. On Microsoft Foundry, the model list depends on the hosting variant, while the data handling status is stated for the endpoint.

## Depends on hosting

Ten models are listed on Microsoft Foundry (hosted on Anthropic), and also on Claude Models on Google Cloud (Google managed), yet are missing from Microsoft Foundry (hosted on Azure).

| Family | Versions missing from Azure-hosted Foundry |
| --- | --- |
| Claude Fable | 5.2, 5.1, 5 |
| Claude Mythos | 5.2, 5.1, 5 |
| Claude Opus | 5.6, 4.7, 4.6 |
| Claude Sonnet | 4.6 |

For Claude Fable and Claude Mythos the gap covers the whole family. A Foundry developer who wants automatic summarization with any of those six models finds it on the Anthropic-hosted variant.

For Claude Opus the gap is partial. Azure hosting lists Claude Opus 5.5, Claude Opus 5 and Claude Opus 4.8, half of the six Opus versions that Anthropic hosting lists. The missing ones sit at both ends of the range, with Claude Opus 5.6 above and Claude Opus 4.7 and Claude Opus 4.6 below.

## Stated for the endpoint

Data handling for the feature is given for `/v1/messages` with `context_management`, and its two statuses disagree:

- **HIPAA:** "Not eligible". A workload that requires HIPAA eligibility cannot depend on threshold compaction.
- **Zero data retention:** "Eligible", with restrictions applying to Covered Models.